A solo developer runs her agent on a mid-tier model and would like it to get a second opinion from a stronger model partway through a task. She also wants to know what each of those second opinions costs.

`CMA_consult_an_advisor.ipynb`, a Claude Managed Agents notebook in anthropics/claude-cookbooks, shows a mid-tier working agent that consults a stronger model mid-turn via an `advisor` roster entry. The entry goes in `multiagent.agents` and is identified by its type:

```json
{"type": "advisor"}
```

The notebook follows the `anthropic.advisor` thread lifecycle on the primary stream. For her cost question, it derives the per-consultation cost from the advisor thread's `usage`. It also covers the redacted delivery arm.